Hotspots in an online anatomy course are saved as numbers from 0 to 1000 so that they work on any screen. The developer's prompt asks a Claude 4.7 model to locate each labeled bone on that same scale, and the results are unreliable.

Claude does poorly with normalized coordinates such as 0 to 1000. The prompt should request absolute pixel coordinates, and the course's own code should normalize them. A suitable request reads: "Give the position of each bone as absolute pixel coordinates, x and y." The answers are pixel positions in the image that Claude processes, after any resize, measured from the top left. The conversion in Python therefore divides by the resized dimensions:

```python
x_norm = x * 1000 / resized_width
y_norm = y * 1000 / resized_height
```

For an image within the model's limits, the resized dimensions equal the original ones.